The WorkOS setup flow, found within a Claude organization's settings, supplies the configuration values for Google Workspace single sign-on (SSO): the ACS URL, the Entity ID, and the SCIM credentials used for automated provisioning. Contacting Support is not how these values are obtained. The admin on a Team plan, Enterprise plan, or Console organization starts the SSO setup flow there and leaves it open next to the Google Admin console while working through the steps.